`container_upload` is a content block type in the Claude Messages API that references a file for the code execution tool to analyze. Upload the file through the Files API, put its ID in the block next to a text block in the user message, and include the code execution tool. In the Python SDK:

```python
client = anthropic.Anthropic()
file_object = client.files.upload(file=Path("data.csv"))

response = client.messages.create(
    model="claude-opus-5-6",
    max_tokens=4096,
    messages=[
        {
            "role": "user",
            "content": [
                {"type": "text", "text": "Analyze this CSV data"},
                {"type": "container_upload", "file_id": file_object.id},
            ],
        }
    ],
    tools=[{"type": "code_execution_20250825", "name": "code_execution"}],
)
```